Often the functions that make software most useful carry the most risk, and this holds especially when a non-deterministic, LLM-powered system is the one calling them. Dexter Horthy reached that conclusion while building autonomous agents for managing SQL warehouses, after seeing that companies were uneasy letting AI perform sensitive actions like dropping database tables without supervision. Anthropic's November 2025 article on YC startups calls this realization the core insight behind HumanLayer.